# Design note: tuning a long-running Claude chat service without guessing at eligibility

A chat service on the Claude Messages API (`/v1/messages`) is being tuned for speed, reasoning depth and long conversations. This note records how each candidate control is rated for zero data retention (ZDR, both Legacy and the beta EFS) and for HIPAA readiness.

| Goal | Control | ZDR | HIPAA |
| :-- | :-- | :-- | :-- |
| Faster inference | `speed: "fast"` | Yes | Yes |
| Reasoning | `thinking`, adaptive thinking, `effort` | Yes | Yes |
| Prompt reuse | Prompt caching | Yes | Yes |
| Cache comparison | `diagnostics` | Yes (qualified) | No |
| Long context | Threshold compaction (`context_management`) | Yes | No |
| Advisor model output | `advisor` tool | Yes | No |
| New system instructions mid-chat | `role: "system"` messages | Yes | Yes |
| Sizing a request | `/v1/messages/count_tokens` | Yes | Yes |

Fast mode uses the same endpoint, and ZDR applies whatever the speed setting. The `thinking` rating excludes thinking titles, which are not HIPAA eligible.

Prompt caching holds KV cache representations and cryptographic hashes in memory until the cache TTL (time to live) expires and promptly deletes them afterward. "Yes (qualified)" means a bounded technical artifact is kept briefly. For diagnostics, that artifact is a fingerprint of hashes and token-count estimates that is compared against the next request. Prompts and outputs are not stored in either case.

Compaction results are round-tripped statelessly through the response, and advisor output arrives in the response with nothing stored server-side, yet neither feature is HIPAA eligible. Mid-conversation system messages use the standard inference path and store nothing server-side after the response. Citations, `search_results` and `inference_geo` can be added under both arrangements.

Under Legacy ZDR, a "Yes" applies to a Covered Model (one that otherwise requires 30-day retention) only if the organization qualifies to use that model under Legacy ZDR.